Treating a missing role list as "no roles" can give a wrong picture of a Claude Enterprise group. If role data is briefly unavailable, the Admin API signals the degraded read with `null` in place of an array, and a retry is the way to tell this case from a group without roles, which shows `[]`. The field to check for this difference is the group's `role_ids`.